**Fix the record and rerun**

"A refusal is corrected and the script rerun — never worked around" is the rule the patch specification of the Claude Security plugin for Claude Code sets for rejected `patches.json` records. One group of refusals concerns the not-confirmed marker. This pairing on a single unit is rejected:

```json
"confirmed": false,
"attack_paths": [
  { "kind": "still_reachable", "text": "GET /thumb?name=../../etc/passwd reaches the same unconfined attachment_path helper through the thumbnail handler" }
]
```

A false `confirmed` on an undeclined unit and a value other than true or false are rejected as well. The refusing script is `patch_artifacts.py`.